**When Claude asks before changing Microsoft 365 data**

Outside Auto mode, a call to a write tool of Claude Desktop's local Microsoft 365 connector normally starts with a prompt to the user, apart from bypass permissions mode in Code sessions on 20.12914.0 or later. For most write tools that prompt may include an approval that lasts. Eleven tools never get that option: the eight send tools plus `outlook_delete_event`, `outlook_respond_to_event`, and `outlook_set_vacation`. Administrators who want a different approval state for a tool set it through `toolPolicy`.